# Questions and Answers: Making a `build-agent` Skill Worth Using

**What is `build-agent`?**
It is a skill in Anthropic's Small Business plugin, kept in the GitHub repository anthropics/knowledge-work-plugins. It guides Claude in turning a business owner's repeated manual task into a named skill that the owner can ask for.

**Would a skill that asks permission at every step be the best design?**
The instructions say no. An approval gate is a pause for the owner's permission, and Claude is told not to attach one to every step, on the grounds that nine approvals is worse than doing the task by hand. Gates go on consequential and ambiguous steps, and the rest run.

**Why not write the new skill in standard business terminology?**
Trust is the reason given. Claude is told to avoid generic business language and use the owner's vocabulary: "Their words, or they won't trust it."

**Which file explains how to learn the task from the owner?**
That is `reference/capture.md`, which deals with getting a complete picture of the task without an interrogation.

**Which file describes how the new skill is put together?**
`reference/skill_authoring.md` covers the structure, the frontmatter and where approval gates belong.

**Is there a record of what tends to go wrong?**
Yes. `reference/gotchas.md` describes the failure modes that produce a skill nobody uses. Together with `reference/capture.md` and `reference/skill_authoring.md`, it completes the set of three reference files that accompany `build-agent`.